One mistyped instrument code is enough to crash a youth orchestra's loan assistant. A parent asks about a cello that isn't on file, Claude requests that ID, and the Python dictionary lookup raises an exception.

Tool results on the Claude API can report the miss instead. A `tool_result` block answers one `tool_use` block, Claude's request to run a tool, and `tool_use_id` links the two. Anthropic's inventory agent tutorial on `claude-opus-5-6` builds one result per call, with `RECORDS` as its dictionary of records:

```python
results: list[ToolResultBlockParam] = [
    {
        "type": "tool_result",
        "tool_use_id": block.id,
        "content": RECORDS.get(str(block.input["id"]), "Not found"),
    }
    for block in response.content
    if block.type == "tool_use"
]
messages.append({"role": "user", "content": results})
```

An unknown ID produces the string "Not found", and the full list travels in one user message. The assistant response must already be in `messages`, whole, because edited or rebuilt thinking blocks bring a 400 error.